**Custom retention timelines on the Claude Enterprise plan**

Custom retention timelines are an option for Claude Enterprise plan customers. They let a customer set how long its organization's data is retained. The option applies to the organization's data and comes in addition to chat deletion, which users on both Team and Enterprise plans can use to remove chats from their visible conversation history in the product.